**Budgeting question: who pays for the daily reviews?**

*We already run the self-hosted Claude Managed Agents server on our own hardware, so I'd penciled in risk detection at zero cost.*

Revise that line, because risk detection checks are billed to your organization. Risk detection has Claude review your agents' sessions, and those reviews are calls to Claude Haiku 5.5 through your inference provider. Hosting the server yourself doesn't remove those model calls.

For planning, note what gets reviewed: the server sends each new or changed session, together with the agent's setup, to Claude. Checks run daily, and one can also be started by clicking **Run check** in the console on your server.